Switching a Claude Enterprise MCP tunnel's Helm install from a setup token to certificates that you make yourself means swapping out one whole block of `values.yaml`. When you supply a certificate authority (CA) and its key, the new block reads:

```yaml values.yaml
certificates:
  caSecret: tunnel-ca
```

When you issue the proxy's server certificate yourself, it reads:

```yaml values.yaml
certificates:
  serverCertSecret: tunnel-tls
```

Either version takes the place of the block that held `setupTokenSecret: tunnel-setup`, which is the form for the setup token option. The block that makes this choice is named `certificates`.